IAM, the Google Cloud system that grants access through roles, governs Claude Managed Agents (beta) on Claude Models on Google Cloud (Anthropic managed). It has two properties that affect security planning. The first is scope: a role applies to every workspace in the Google Cloud project, so it cannot be relied on to confine a workload to one of them. The second concerns revocation: taking Google Cloud access away leaves a running session running and leaves a scheduled deployment on its schedule. Separate projects address the first property. The Managed Agents stop steps, which begin with a `user.interrupt` event, address the second.